**How to follow a former champion to a new company with Common Room's contact-research skill**

The contact-research skill in the Common Room plugin, published in Anthropic's knowledge-work-plugins repository, includes a procedure for a contact already in Common Room who has changed jobs.

1. **Spot the move.** The Contact properties `jobChangeDate` and `previousCompany` show a job change, and `currentCompany` carries the new company's `domain`.
2. **Confirm the person was a champion.** The check on the new company applies to contacts who were champions.
3. **Look up the new company.** If it is in Common Room, Claude uses `commonroom_list_objects` to find its owner, customer status and any open opportunity. Otherwise it turns to Common Room's Prospector data and queries `ProspectorCompany` with `groupWebsite` `eq` the domain, requesting `description`, `employees`, `revenueRange`, `subIndustry`, `technologies` and `location`. The skill warns that `like` on this filter returns unrelated companies, so the match is exact.
4. **Rate the fit against the company context.** Company context is what the user's company sells and who it sells to (its ICP). It is loaded only for steps involving fit, ICP or positioning, and this is one of them; a plain lookup goes without it. Claude reads `Me.company` for the name, domains and summary. If that is empty, the fallbacks in order are an Organization lookup, a web search and a question to the user, asked once per session.
5. **Choose the next action.** When the new company is a customer or has an open opportunity, Claude is to tell that company's owner instead of offering outreach. In any other case, and only if the move is worth acting on, Claude offers outreach through the compose-outreach skill or enrollment through the contact-actions skill.